**Sharing one success constant across both result blocks**

*I defined `const ok = "code_execution_result"` and compare it in every code execution case of my Go handler. Reasonable?*

It matches only one of the two blocks. In the Anthropic Go SDK the `b.Content.Type` string for a successful, readable result depends on the block type: `BashCodeExecutionToolResultBlock` uses `"bash_code_execution_result"`, and `CodeExecutionToolResultBlock` uses `"code_execution_result"`.

```go
case anthropic.BashCodeExecutionToolResultBlock:
    if b.Content.Type == "bash_code_execution_result" {
        fmt.Println("stdout:", b.Content.Stdout, "exit:", b.Content.ReturnCode)
    }
case anthropic.CodeExecutionToolResultBlock:
    if b.Content.Type == "code_execution_result" {
        fmt.Println("stdout:", b.Content.Stdout, "exit:", b.Content.ReturnCode)
    }
```

What the two share is the field names: output sits in `b.Content.Stdout` and the exit code in `b.Content.ReturnCode`. Because `b.Content` is a union, test `Type` before reading either field.